**Why the elicitation link comes back null**

If an `agent.mcp_elicitation` event in beta Managed Agents on Amazon Bedrock asks for a link to be opened but shows null instead, check who is reading it. The link is visible solely to the person who created the session, so fetch the event signed in as them. Read that way, it is an `https` address of up to 8,192 bytes, free of port, user name and password, on `bedrock-agentcore.{region}.amazonaws.com`, with the Region taken from the gateway's `gateway_arn`. The field holding it is the request's `url`.